**Q: My request builder always sets `stream` and `fallbacks`, attaches images and defines tools. Which of those survive in Claude's Message Batches API?**

The images and the ordinary tool definitions carry over, while `stream` and `fallbacks` have to go. The Message Batches API, which processes Messages API requests asynchronously, supports most Messages API features, including vision, tools and caching.

A request inside a batch has these restrictions:

- It can't set `stream`.
- It can't set `speed`.
- It can't set `fallbacks`.
- It can't set `max_tokens: 0`.
- It can't use async tools, meaning the wait tool or `status` on a `tool_result`.

Give your builder a batch mode that omits those settings. Review the tool setup too, since tools in general are supported but async tools are not.